A standards guide created for a Claude legal review Project, the document that records a firm's review approach, can also serve as the basis for onboarding material. Ask Claude to turn it into a training document for new associates. That document can explain the review philosophy, walk through the workflow, and include annotated examples showing how the team handles common issues.